**Q: My read is that the deny list in the Claude Code Migration Kit stops accidents but wouldn't stop something that's really trying to get around it. Correct?**

Yes. The Claude Code Migration Kit describes the deny rules in its `settings.json` template as guardrails against accidental invocation of commands inside agent loops, and it says explicitly that they are not a security boundary. The reason lies in how the rules work: they rely on pattern matching, and a determined wrapper script can bypass that matching. They serve to keep a loop agent from running a banned command such as `git reset`, a build or a test suite by accident during a migration.